**On-call conversation: Bedrock credentials resolve, but the agent won't save**

Two engineers are looking at a self-hosted Claude Managed Agents server whose `inference.provider` is `bedrock`.

**Priya:** I pointed an agent at a model that's newer than our server's release, and the save came back with `model is not supported`. The log shows that our AWS credential was found:

```text
level=INFO msg="upstream credential resolved" provider=bedrock
```

**Tomas:** That line says only that the server found a credential. With `bedrock` or `anthropic`, the error on save means the server hasn't found the model. There are two causes to check: it can't read the provider's model list, or Amazon Bedrock lists the model under another ID.

**Priya:** How do I test the first one?

**Tomas:** Look at the list permissions and at the `inference.list_models` setting. Those are the two places to check when a Bedrock server can't read the list.

**Priya:** Suppose we can't get the list readable.

**Tomas:** Then add a model entry, meaning an entry for that model in the server's settings. With one, the server can use the model without the list. Give it an `effort_default`, or the model can inherit an earlier model's default effort level.

**Priya:** And if the list is readable but the save still fails?

**Tomas:** Compare our `model_id_prefix` setting with the IDs of the model's inference profiles in Amazon Bedrock. When no profile ID starts with that prefix, the model is listed under an ID other than the one the server looks for. The fix is to map the model ID.

**Priya:** Either fix changes a setting, so I'll restart the servers before saving the agent again.